# How to follow SSO sign-ins in the Claude Compliance API

Single sign-on (SSO) sends a user to an identity provider (IdP) to authenticate. The Claude Compliance API activity feed reports the start and the outcome of that flow as separate activity types.

**1. Request the three types.** Use the `activity_types[]` filter, which cannot be combined with `exclude_activity_types[]`:

```http
GET /v1/compliance/activities?activity_types[]=sso_login_initiated&activity_types[]=sso_login_succeeded&activity_types[]=sso_login_failed
```

Keep paging until `has_more` is `false`, since a page may hold fewer than `limit` activities while more remain.

**2. Sort entries by `type`.** A user starting the flow produces `sso_login_initiated`. A successful SSO sign-in produces `sso_login_succeeded`, and a failed attempt produces `sso_login_failed`.

**3. Read `idp_connection_id` according to the type.** All three types have this optional, nullable field, with different meanings:

- On `sso_login_initiated`, it names the IdP connection the user was sent to. Expect `null` or no field when the user was not directed to a single connection, such as when they pick one on the next page.
- On `sso_login_failed`, it names the connection the sign-in came through. Expect `null` or no field when the attempt could not be matched to any of the parent organization's IdP connections.
- On `sso_login_succeeded`, it names the connection the user signed in through, with the same unmatched case as a failure.

In every case, activities recorded before the field was introduced lack it.

**4. Check `auth_method` on successes.** The `sso_login_succeeded` type reports how the user authenticated as "sso" or "unspecified". The field can be null, and older activities from before its introduction may not include it at all.